**Running your own code when something happens in Claude Code**

Priya maintains a billing service and wants Claude Code to do small things at particular moments, such as counting each time Claude uses a tool and printing the total on request. So far she has scrolled back through the transcript and counted by hand.

A Claude Code mod fits this job. A mod is a Claude Code plugin with an entry file called the hooks module. That file is written in JavaScript or TypeScript, and Claude Code calls its functions when events happen.

Priya has two ways to make one. She can describe what she wants in a Claude Code session and ask Claude to write it, or she can write the files herself, which teaches her how a mod's code works. Either way she needs Claude Code v2.1.287 or later.